JAKALA chose Claude over other frontier models for three reasons, according to Anthropic's case study. In JAKALA's evaluation, Claude reasoned well over long, messy real client data, behaved markedly more consistently in multi-step, tool-calling workflows, and had a safety and steerability posture matching the bar set by regulated clients. JAKALA's Marco Di Dio Roccazzella said Claude "refuses cleanly, asks for clarification rather than guessing, and is auditable" as banking, insurance, and telco clients require. The evaluated version goes unnamed; JAKALA's production agents used Claude Opus 4.6, Claude Sonnet 4.6, and Claude Haiku 4.5.